Amara reviews every new pipeline at a small payments startup, and she dislikes seeing another long-lived key stored in a repository's settings. A colleague's draft workflow for AI security scans asks for exactly that, so she asks whether there is another way to sign in.

The sample workflows of the Claude Security GitHub Action, the CI form of the Claude Security plugin for Claude Code, authenticate with a Claude API key:

```yaml
anthropic_api_key: ${{ secrets.ANTHROPIC_API_KEY }}
```

The plugin's CI documentation recommends setting up Workload identity federation and using that instead, because it keeps no secret in the repository. That answers Amara's objection directly.

Alternative authentication methods are available as well, such as Google Cloud, Bedrock or Foundry. Each has its own section in the documentation, which a team follows in place of the prerequisite step that creates the API key.